**Q: Ingestion with the cookbook's `ContextualVectorDB` runs one chunk at a time for me. How do I parallelize it, and will the token totals stay correct?**

Raise `parallel_threads`, which defaults to 1. In the Claude Cookbook guide "Enhancing RAG with Contextual Retrieval" (September 13, 2024), the Python method `load_data(dataset, parallel_threads=1)` submits one Claude context-generation call per chunk to `ThreadPoolExecutor(max_workers=parallel_threads)` and collects results with `as_completed`.

The totals are protected by a `threading.Lock`, stored as `self.token_lock`, which guards the four shared counters:

```python
with self.token_lock:
    self.token_counts["input"] += usage.input_tokens
    self.token_counts["output"] += usage.output_tokens
    self.token_counts["cache_read"] += usage.cache_read_input_tokens
    self.token_counts["cache_creation"] += usage.cache_creation_input_tokens
```

`usage` is the usage object from each Messages API response.